**Claude Enterprise custom retention window and the Compliance API record**

A custom retention window in Claude Enterprise deletes conversation content automatically on the schedule an organization sets, but it limits what members keep, not what the compliance record holds. Data reached through the Compliance API, the record of activity events, chat data and file content, follows its own model. Activity feed events and remote session transcripts (sessions run on Anthropic's servers, not on a member's machine) are kept six years whatever window is set. Local session transcripts from Cowork and Claude Code differ: they follow the custom window when it is finite, or six years otherwise.